At a planning session for a library's mobile app, eight teammates have covered the table with sticky notes. Aisha, who is facilitating, wants everyone to see together which ideas are worth their cost.

The Value vs Effort Matrix, described by the roadmap-update skill in Anthropic's Product Management plugin, is recommended for visual prioritization in team planning sessions and for building shared understanding of tradeoffs. It is a 2x2 grid, and each initiative lands in one quadrant that carries its own instruction.

Quick wins (high value, low effort) are done first. Big bets (high value, high effort) are worth the investment but need careful planning and proper scoping. Fill-ins (low value, low effort) wait until the team has spare capacity. Money pits (low value, high effort) are not done at all, and Aisha removes those notes from the backlog.